Relocating an `AGENTS.md`, a `CLAUDE.md` or stored memory looks like harmless tidying, yet in a Claude conversation already under way none of the earlier thinking survives it when the text leaves `system` or the opening message. The Claude API answered such an edit with a 400 in `"error"` mode when it was observed on 2026-12-16. To make the move work, pick a point between tool rounds, delete every earlier `thinking` and `redacted_thinking` block a single time, and keep a record of having done so. This one-time, remembered deletion is called a recorded strip.